**What goes into a character pack for claude-desktop-buddy?**

A character pack, which supplies a custom GIF pet, is a folder with `manifest.json` and 96px-wide GIFs. The whole folder must fit under 1.8MB. The manifest has a `name`, a `colors` object of hex values, and a `states` object that maps the seven states to GIF files:

```json
{
  "name": "bufo",
  "colors": {
    "body": "#6B8E23",
    "bg": "#000000",
    "text": "#FFFFFF",
    "textDim": "#808080",
    "ink": "#000000"
  },
  "states": {
    "sleep": "sleep.gif",
    "idle": ["idle_0.gif", "idle_1.gif", "idle_2.gif"],
    "busy": "busy.gif",
    "attention": "attention.gif",
    "celebrate": "celebrate.gif",
    "dizzy": "dizzy.gif",
    "heart": "heart.gif"
  }
}
```

The `characters/bufo/` folder in the anthropics/claude-desktop-buddy repository is a working example.